**Why spans go missing after a burst of calls from code**

A trace can lack spans after a piece of JavaScript in Claude Code's experimental Code Mode makes many tool calls. Two situations cause the loss: Claude Code exiting immediately afterward, and a collector that isn't keeping up. An audit built only on traces can therefore miss calls. The remedy is to export OpenTelemetry events too and use those for auditing. To keep from losing the events in turn, the collector has to answer fast and take large requests.